A help desk technician at a university gets a ticket from a department head, who wants to ask Claude questions about the organization's usage and assumes someone must switch the feature on first. The feature is Analytics Chat, and it is on by default for the Claude Enterprise plan, which the university has. It is located on the Analytics page in Claude. Access follows a simple test: anyone who can see the All activity view under Analytics has access to Analytics Chat. The technician therefore asks the department head to select Analytics in the left sidebar and check whether All activity appears. If it does, the department head can open the Analytics Chat tab and start asking about adoption, spend, seats, connectors or skills.